**Could someone show a complete Anthropic federation rule for an Okta service app? I want to see every field together.**

This example rule for Claude API Workload Identity Federation maps an Okta service app to an Anthropic service account:

```json
{
  "name": "okta-pipeline",
  "issuer_id": "fdis_...",
  "match": {
    "subject_prefix": "0oa1b2c3d4e5f6g7h8i9",
    "audience": "https://api.anthropic.com"
  },
  "target": { "type": "service_account", "service_account_id": "svac_..." },
  "workspace_id": "wrkspc_...",
  "oauth_scope": "workspace:developer",
  "token_lifetime_seconds": 600
}
```

The `subject_prefix` value is the Okta app's Client ID, which Okta places in the `sub` claim under `client_credentials`. The `audience` is the fixed value that Anthropic validates. Fill in `issuer_id`, `service_account_id` and `workspace_id` with your own federation issuer, service account and workspace IDs. This example uses the `workspace:developer` scope and a token lifetime of 600 seconds.